**I administer Claude Desktop on third-party (3P) for my company. How do I switch on the built-in browser?**

Two routes exist, and the second depends on where you manage the app. The first is to set `builtinBrowserEnabled` to `true` in your managed configuration and then restart Claude Desktop. The second applies if you manage the app in the Enterprise Admin Console, in which case you can turn the browser on from there. Anthropic's Claude changelog listed both routes on Sep 17, 2026. They enable the built-in browser for Cowork and Code sessions in Claude Desktop on third-party (3P), which is the version that sends model inference through a provider your organization has configured.